Three kinds of answer card that Claude showed on the web, namely quizzes, translations and links, came to phones when Anthropic extended them to the Claude iPhone and Android apps. The mobile versions resemble the ones on claude.ai. Anthropic said the cards were rolling out when it announced them in its claude.com changelog, in the entry titled "Quiz, translation, and link cards on mobile".